# Design note: building your own transparency log verifier

**Scope.** This note covers a custom verifier for the Access Transparency transparency log, used instead of Anthropic's `axt-verify`. The log is in beta, so endpoints and response shapes can change. It follows C2SP tlog-tiles, an open format that serves signed checkpoints plus static tiles of hashes and entries.

**Where proofs come from.** Hash tiles are the primary interface, and the proof endpoints exist for convenience. A tlog-tiles client can compute both inclusion proofs (an event is in the log) and consistency proofs (the log only grew) from tiles, provided it supports ECDSA note keys. A generic client needs a thin wrapper that adds the `x-api-key` and `anthropic-version` headers. With a parent-organization key, the wrapper also sends `organization_id`.

**Key handling.** Either approach below works, with different duties:

- *Pinned fingerprints.* Load the new fingerprint and its switch date before that date. Anthropic posts planned rotations under "Published key fingerprints" no less than 30 days ahead.
- *Locally held key set.* Refetch the set whenever a signature carries a key hash the verifier does not hold.

**Leaf versions.** Do not assume a single leaf layout. A leaf is an event's entry in the log, and its opening byte, the version, determines which fields it commits to. Several versions can coexist in one log. A verifier rebuilds the applicable entries for an event and accepts the event when the inclusion proof matches one, so nobody tracks versions per leaf. Teams also running `axt-verify` need a release that rebuilds the newest version their log writes.

**Timing.** If the design calls the inclusion proof endpoint, treat a `404` on a freshly served event as retryable after a short delay, since the covering checkpoint may not be published yet. Escalate when that proof is still unavailable a day later.